**What Zoom's Virtual Agent samples are a guide to, and what they are not**

Implementation patterns are what zoom/virtual-assistant-android-sample and zoom/virtual-assistant-iOS-sample should be used for; they should not be taken as the canonical authority on naming. That advice comes from the samples validation in the virtual-agent skill of the Zoom plugin, a partner-built Claude plugin. The validation points to a naming difference between code and docs: the docs say "Virtual Agent", whereas the sample classes are named with "LiveSDK" and "Virtual Assistant".